Daniel manages the product for a real-estate firm's virtual viewing tool, and an executive has asked him a blunt question: if Zoom itself goes down for a while, what happens to the viewings that agents are trying to book?

The Zoom plugin, a partner-built Claude plugin, covers this in the concrete fallbacks of its High-Volume Meeting Platform pattern. For a downstream Zoom outage, the "circuit breaker opens and create commands stay queued." A circuit breaker is a guard that, when open, stops calls from going to a failing service. Create commands are the requests to make new meetings, and they remain in the queue during the outage. Daniel can therefore answer that under this pattern the booking requests are held while Zoom is unavailable. The plugin recommends the pattern when a degraded-but-safe mode is needed during Zoom or network instability.